**The `to` field in Claude Code's `telemetry` mod**

`to` is the field with which an entry handed to Claude Code's `telemetry` mod names where it goes. Its default value, `anthropic`, marks the entry as one the mod handles itself. The value `collector` refers to the telemetry collector an operator configured; an entry addressed there is passed on to what lies beneath the mod untouched, no matter which plugin made the call. The field serves only as a destination, and `to` is never part of a row that the mod records.